**Why an error-free provider switch can still lose features**

A self-hosted Claude Managed Agents server can change providers, raise no error, and still be missing a capability that its agents relied on. Some features exist only with certain backends, and their absence is sometimes silent. Availability may also differ from one model or region to another, so read what the provider itself documents. The setting behind these differences is `inference.provider`, which names the service answering model calls. Confirm what a provider supports ahead of choosing it or switching to it.